**Taking laptop instructions to Cowork**

Every Monday, Hana, a marketing analyst, has Claude Code on her laptop build a campaign summary from instructions stored in `~/.claude/skills/weekly-summary/SKILL.md`. She would like the same routine in Cowork and as a scheduled task.

The way to get there is to enable this personal skill for her claude.ai account, which makes it usable in places such as Cowork, cloud sessions and scheduled tasks. Enabling it means uploading it to claude.ai, so the upload rules apply even though the file began as a Claude Code skill. Its frontmatter (the settings header) must be limited to the six Agent Skills spec fields: `name`, `description`, `license`, `compatibility`, `metadata` and `allowed-tools`.

Hana's file also sets `effort: high`, a field that Claude Code accepts but the spec doesn't. She removes that line first, since otherwise the upload fails.